**I'd like to tidy the `verify/` prefix in our self-built EFS bucket with one small expiration rule of my own. Harmless?**

Leave it out. If you create the Amazon S3 bucket for Enterprise Frontier Safeguards (EFS, in beta) customer-owned storage with your own tooling, copy the lifecycle rules from the CloudFormation template that the Claude Console's **Connect storage** dialog provides, and add no others. **Test setup**, the dialog's check of your configuration, fails when the bucket has an additional rule that expires objects, and a cleanup rule for `verify/` would be one. Trimming the list is also a problem: the test fails if any of the template's required lifecycle rules is missing. Aim for a set of rules identical to the template's.